**Separate edits when the team doesn't use git**

Ravi administers the tooling for a firmware group whose code lives in a version control system other than git. Developers report that their Claude Code background sessions, started with `claude --bg`, all write into the same directory.

Outside a git repository, background sessions edit the working directory directly and are not isolated from one another. The fix for other version control systems is a `WorktreeCreate` hook. Once Ravi configures one, Claude isolates the edits of background sessions the same way it does for git, where each session moves into its own worktree before changing files.

The failure case deserves his attention. If the hook fails in a directory that isn't a git repository, Claude skips isolation for that directory and edits the working directory in place, so a broken hook returns the group to shared edits.